**Our cleanup job reads a memory, decides it's stale and then deletes it through the Claude API on Amazon Bedrock. Can I make the delete go through only if the content hasn't changed since I read it?**

Yes. The beta Delete a Memory endpoint on Amazon Bedrock has an optional query parameter for this, `expected_content_sha256`. Pass the `content_sha256` value that you saw for the memory, written as 64 lowercase hexadecimal characters:

```
DELETE /anthropic/v1/memory_stores/{memory_store_id}/memories/{memory_id}?expected_content_sha256=<64 lowercase hex characters>
```

The memory is deleted only when its current `content_sha256` equals the value you supplied. When the two hashes differ, you get HTTP status 409 and the memory stays in place. Leaving the parameter out makes the delete unconditional.